After a customer call, a startup founder has three topics worth writing about. He also wants to check whether one was already planned, group related posts together, and see how a draft read before a colleague edited it.

The Ordinal connector for Claude handles each of these inside his workspace on Ordinal, a social media platform for business-to-business teams. It can capture ideas, search the content calendar, organize posts with labels, and review a post's version history. He can ask Claude to save the three topics as ideas, search the calendar for the overlap, apply a label, and look back at earlier versions of the draft.

The connector's tool list includes:

```
ordinal_create_idea
ordinal_manage_idea
ordinal_manage_labels
ordinal_list_post_versions
ordinal_get_post_version_content
```